**`outcome unknown.` in a Claude Code transcript**

A transcript line ending in `outcome unknown.` tells you Claude Code has stopped following an MCP task, a tool call that a Model Context Protocol server runs as a long job. Calling the tool a second time may repeat work the server already did. Find out from the server what was done before you call it again, for example by asking Claude to use the server's other tools.